**Where the parsed object lands in Go, PHP, Java and C#**

A developer porting a structured output feature on Claude API message threads (beta) between languages has one constant: the format is supplied when the SDK helper is created, and no later turn may alter it. Delivery varies. Go fills a struct of yours during `Send`, the one referenced by `Params.OutputConfig.Format.Schema`. PHP attaches the result to the text blocks as `parsed` during `send()`, provided `outputConfig` names a model class. Java declares the class with `outputConfig(MyClass.class)` when creating the helper through `thread(...)`. C# passes the type to `client.Beta.Messages.Thread<T>(...)`.